**Listing every install's CA before revoking one**

Requests break at once on an MCP tunnel install in Claude Enterprise whose certificate authority (CA) gets revoked, and they stay broken until the CA is replaced or re-added by an Owner. The safeguard is a fingerprint list covering all installs: running, stopped, and sharing a host or cluster. On Docker Compose, work in each install's deployment directory, remembering that added hosts rely on their first host's CA. On Helm, target each install by its name and cluster context. This step is called "List the CAs in use"; research preview tunnels follow it from release 3.0.0.